Additions and edits are saved, but removals are not sent, when you cancel a self-hosted worker for Claude Managed Agents (beta) with a session in progress. An agent might delete an outdated note just before the cancel; unless a previous sync already carried that deletion over, the memory store keeps the note. New and modified files do get uploaded, the local store directories get removed, and the session is shut down ahead of exit. All of this is the worker's teardown.